A certificate issued by a certificate authority (CA) that you tried and then backed out of may still be in use on a Claude Enterprise MCP tunnel. The proxy serving it could sit on an added host. To let the Owner's comparison account for it, the engineer includes the new CA's fingerprint among the expected CAs whenever such a proxy might exist. The tunnel check handles this return to the old CA in its second step, which adds other CAs that a proxy might still serve.